"Spend less" means two things at a fitness-coaching startup. Finance wants the tuning experiment kept under a ceiling. The product lead wants every production request to the Claude API to be cheaper while the eval score holds.

In the `/claude-api hillclimb` workflow, the first is only a cap on the loop's spending. The second makes cost the goal, which narrows the loop to a fixed order of levers:

1. Caching health
2. Prompt audit
3. A model × effort staircase walk, over combinations of model and `effort`
4. A prompt climb on the frozen model
5. A down-left re-probe
6. A registered joint confirm

A cost goal also brings pre-registered adoption gates, meaning criteria for keeping a change that are fixed in advance, and cost-specific stopping rules. `cost_usd` must be among the `perf_fields` in `_state.json`.